A picture, a block list, each layer starting at the ground, and a schematic file for Litematica or WorldEdit: these four items make up what a Minecraft player receives after describing a build, such as a castle, to Claude through one marketplace plugin. That plugin is House Blueprints for Minecraft, and its listing on claude.com names these items as the plan to build from.